**`registers none of its hooks` in the Claude Code debug log**

A debug log line containing `registers none of its hooks` names the skill that went past Claude Code's skill hook limit, the per-session cap on hooks from one source of skills (v2.1.304 or later). To produce it, start a new session from your shell:

```
claude --debug
```

In the Desktop app, type `/debug` first in a new local session instead. Invoke the same skills in the same order as before, including those Claude invoked, since the hook and matcher totals grow skill by skill. Ask Claude to invoke any skill you can't type as a command. Then search the log.